A help-desk technician at a game studio gets a run of tickets saying that the desktop version of the coding assistant worked on Friday and doesn't today. Before troubleshooting individual laptops, she wants to rule out an organization-wide switch.

The Claude Compliance API answers that question. When Claude Code Desktop is disabled for an organization, the activity feed records `org_claude_code_desktop_disabled`; when it is enabled, the feed records `org_claude_code_desktop_enabled`. She can ask for the first type directly:

```http
GET /v1/compliance/activities?activity_types[]=org_claude_code_desktop_disabled
```

A recent result names an `actor`, which tells her whom to ask. Records of both types can also include `previous_value` and `current_value`, each an optional boolean or null. The `activity_types[]` filter cannot be combined with `exclude_activity_types[]` in the same request.